**How the Compliance API records MCP servers and directory credentials**

The Compliance API activity feed, read with `GET /v1/compliance/activities`, lists activities for the authenticated tenant. Several activity types concern MCP servers and MCP directory listings.

Adding an MCP server to the organization produces an activity of type `mcp_server_created` (the `McpServerCreated` object). It identifies the server in two ways: `mcp_server_id` holds the tagged ID, and `mcp_server_name` holds the display name. Removing a server produces `mcp_server_deleted` (`McpServerDeleted`), which carries the same two fields.

The creation activity can also describe how the connector authenticates. Its optional `auth_method_type` is one of `no_auth`, `oauth`, `static_headers` or `unspecified`. The field appears only when the request that added the server declared an authentication method, and it is absent otherwise. A companion field, `header_count`, is a number that tells how many request headers the request declared. It appears when the request declared an auth method or declared no auth, and it is absent in other cases.

A separate activity, `mcp_directory_server_updated`, covers changes to the organization's MCP directory listing. Some of its actions concern sign-in credentials: `credential_set`, `credential_rotated` and `credential_cleared`. For such a credential action, the optional `credential_types` array names the kinds of credential that changed, drawn from `client_id`, `client_secret`, `header` and `unspecified`. Only the kind is kept. The credential values, the client IDs and the header names aren't recorded, so an entry of `header` shows that a header credential changed without revealing which header it was or what it contained.